Viktor runs an on-call bot that receives security findings over HTTP, and its logs are full of signature failures. He knows the secret has changed and wants the exact steps to get messages flowing again.

The messages come from Claude Security (beta, Claude Enterprise plans). When projects moved from the earlier version, retired on November 23, 2026, webhooks other than Slack ones got a new signing secret and Standard Webhooks signatures. To update the receiver:

1. Open Webhooks and click "Rotate signing secret."
2. Copy the secret, which is shown once.
3. Add it to the receiver with a Standard Webhooks check.
4. Turn the webhook on if it's off, then click "Send test event."

Because the secret appears only once, Viktor should copy it right away. Until the bot is updated, the messages it refuses are dropped after a few retries.